Hours spent on a request for quotation (RFQ) that cannot be won profitably could have gone to one that can. A job with the wrong material, a never-held tolerance, a size beyond the plant's envelope or an impossible date is either lost or won at a loss, and pricing it often occupies the most senior person in the department. Declining on defensible grounds hands those hours back to winnable RFQs. For that reason `bid-no-bid.md`, the bid/no-bid reference of the Claude for Manufacturing `customer-inquiry-intake` skill, counts a no-bid as a win.